**Q: I maintain a small library and run Claude Fable 5 at `xhigh`. What wording stops it from building for needs we don't have yet?**

At higher effort settings (effort trades intelligence against latency and cost), Claude Fable 5 can tidy or refactor without being asked. Limit the scope in your prompt:

```text
Don't add features, refactor, or introduce abstractions beyond what the task requires. A bug fix doesn't need surrounding cleanup and a one-shot operation usually doesn't need a helper. Don't design for hypothetical future requirements: do the simplest thing that works well. Avoid premature abstraction and half-finished implementations.
```

The third sentence answers your concern directly, since it rules out design for imagined future needs. The second supplies two concrete cases, the bug fix and the one-shot operation. The last makes clear that a simple solution must still be a finished one.